Cells from Marco's three sequencing runs cluster by the day they were processed instead of by biology, and he has been labeling each cluster by hand in a spreadsheet. As a graduate student, he wants Claude to help him merge the runs properly and then name the cell populations.

Both jobs fall within the scVI-Tools skill bundle, a single skill for Claude that covers deep learning-based single-cell analysis with scvi-tools. For batch integration, which combines data from separate batches, the bundle covers scVI and scArches. For cell type annotation, which assigns identities to cells, it covers SCANVI and CellAssign. Marco downloads the scvi-tools skill ZIP file, installs it in Claude.ai or Claude Code, and asks Claude about scVI or scArches for merging his runs, then about SCANVI or CellAssign for labeling.